**Conditions for a non-Claude turn**

A non-Claude turn is a reply in a Claude conversation that some other model wrote. Under preserved thinking, where replayed `thinking` blocks require an unchanged history before them, such a turn leaves earlier blocks valid on models such as Claude Fable 5.1 if all of these hold:

- It is appended after the existing history.
- It is an ordinary assistant message with `text` and `tool_use` content.
- It has no `thinking` blocks.
- Nothing earlier in the conversation changes.